**Our CA replacement on a Claude Enterprise MCP tunnel stalled at the two-CA limit. I heard you can't revoke anything mid-replacement, so are we stuck?**

Not for that reason. A certificate authority (CA) should be revoked only when no replacement is under way, but a replacement that stopped at the limit of two CAs doesn't count as under way.

The other condition still applies: each install has to pass a tool call test on the CA that stays. An install is exempt from the test if its CA is revoked or expired, or if it serves no requests. Even then, its CA remains on your list of CAs in use. Research preview tunnels follow these rules only on release 3.0.0 or later.